**Keeping a parent rule in force under subdirectory policies**

In Claude Approvals, a directory such as `services/billing/` can have its own `.claude/approvals.yml`. To make a parent file's rule keep counting beneath such files, mark it `nested: inherit`. To go further and have a rule replace both the lower files' rules and its own file's `overwrite` rules, give it a `verdict` (what Claude does and who has to approve) and mark it `nested: bypass`. A rule with no `nested` key follows the top-level `nested` value of its file, which is `overwrite` when omitted.

```yaml
  - purpose: "Lock files take one person everywhere."
    paths: ["**/*.lock"]
    nested: bypass
    verdict: { claude: comments, seats: 1 }
```